February 1, 2027 is a date to track when serving end customers with zero data retention (ZDR) on Claude Platform. The first time you serve an end customer with ZDR on that day or later, they have to be eligible, which requires a direct agreement with your company and a fit with Anthropic's criteria. The model to which this dated requirement applies is Claude Opus 5.6.